Samir writes small automation scripts for his game studio. He wants a script to open a fresh Claude Code tab in VS Code for an engineer, ideally with a request already supplied, without anyone clicking through menus.

Claude Code 2.1.72 added a URI handler for VS Code that does this. A URI handler lets a link trigger an action in an application, and this one opens a new Claude Code tab programmatically:

```
vscode://anthropic.claude-code/open
```

The handler accepts two query parameters, `prompt` and `session`. Both are optional, so the bare URI above is enough to open a new tab. Samir's script can open that URI as written for the simple case, and add the `prompt` parameter when it has a request to pass along.